Innovation velocity and test coverage are two of the key metrics at Rakuten, as Anthropic's customer case study on the company describes them. A third takes its name from the company's strategy for bringing AI into all of its business operations, a strategy under which Rakuten builds AI agents and large language models both from the best open models and from the ground up. The strategy is called "AI-nization," and the metric is the "AI-nization ratio."